Two things must be in place before Python code declares an advisor, a stronger model that a Claude Managed Agents agent can consult mid-turn, in its `multiagent` roster. One is an SDK release that includes the typed roster shape, and the other is the beta value sent with each request. The SDK requirement is version 0.121.0 or later of the `anthropic` package:

```
pip install -U "anthropic>=0.121.0"
```

The beta value is the same one that Managed Agents normally uses, passed as `betas=["managed-agents-2026-04-01"]`.